**Review checklist for command hooks in a Claude Code plugin**

Command hooks execute bash commands in response to Claude Code events. A reviewer can check a plugin's hooks against practices from the hook-development skill in Anthropic's plugin-dev toolkit.

**Is the command path portable?** The skill advises always writing hook commands with `${CLAUDE_PLUGIN_ROOT}`, the variable that points at the plugin directory:

```json
{
  "type": "command",
  "command": "bash ${CLAUDE_PLUGIN_ROOT}/scripts/validate.sh"
}
```

**Does the script validate its input?** Input validation is something the skill says to do always in command hooks. Its example opens with `set -euo pipefail`, captures stdin with `input=$(cat)`, and pulls out `.tool_name` using `jq -r`. The name must fit the regex `^[a-zA-Z0-9_]+$`. When it does not, the script responds like this:

```bash
echo '{"decision": "deny", "reason": "Invalid tool name"}' >&2
exit 2
```

**Are file paths checked?** The recommended script reads the target path from the tool input:

```bash
file_path=$(echo "$input" | jq -r '.tool_input.file_path')
```

It then applies two tests. A path that includes `..` is refused with the reason "Path traversal detected", and a path that includes `.env` is refused with the reason "Sensitive file".

**Do refusals use the right channel?** In every one of these checks the deny decision is written as JSON to stderr and the script exits with code 2.

For full scripts to compare against, the skill provides `examples/validate-write.sh` and `examples/validate-bash.sh`.